**Things to remove before upgrading self-hosted Claude Managed Agents**

Several upgrade fixes consist of deleting or disabling something. Each item below names its version condition. Unless noted, server settings change only in the new release's files.

**From 0.16.0 or earlier**

- *A proxy's `cache_control` injection.* If a proxy adds `cache_control` to model calls, those calls can fail on the new release. Disable the behavior in the proxy itself.
- *Streaming to the gateway.* When an `anthropic-messages` model gateway rejects streaming, set `inference.gateway.streaming` to `false`.
- *All `web_tools` settings.* Delete every one if that kind of gateway rejects web tools. Expect two results: agents that name a web tool and leave it on are refused by the server, and the remaining agents lose the tools silently, with no error.

**From 0.18.0 behavior to 0.20.0**

Release 0.20.0 handles custom header names, trace headers, and log export differently from 0.18.0. Two of those three lead to removals.

- *Reserved or duplicate names in `inference.headers`.* Underscores are now read as hyphens, and a reserved or repeated name prevents startup. `x_api_key` has to go because it becomes the reserved `x-api-key`. Where a pair of names differs only by `_` versus `-`, drop one.
- *`OTEL_LOGS_EXPORTER`.* Release 0.18.0 ignores it and 0.20.0 acts on it, so unset it unless you intend to export the server log. Setting `otlp` ships the log, whose lines can identify people, to your OpenTelemetry collector. A value outside `otlp`, `console`, and `none` stops the server from starting.

The third difference is an addition: with trace export, the server forwards a caller's `tracestate` alongside `traceparent`, so allow it on MCP servers and model gateways that reject unknown headers.